Writing a profile of how investment firms adopt new software, a journalist named Oskar wants to know who signed off before Airtree's staff began using an AI assistant, and whether anyone keeps track afterward.

Airtree is a venture capital firm with a portfolio of 130+ companies, and the assistant is Claude Cowork, which gives Claude access to local files and lets it complete tasks autonomously. Partner Jackie Vullinghs answered both questions in an interview with Anthropic. Before use, Cowork underwent an initial assessment by Airtree's IT Security, Risk and Compliance managers. The firm also maintains a record of usage, which Vullinghs said is for accountability. She raised both steps when asked how Cowork fits a firm that handles sensitive information across the investment lifecycle, saying Airtree needs to be deliberate and transparent about how AI is used.